**Q: I'm new to Azure admin work. Before I start connecting Claude Desktop to Microsoft Foundry, what rights do I need, and do I repeat the setup for every user?**

You do the Azure setup once per Azure subscription, not once per user. For Claude Desktop on 3P (third-party) with Microsoft Foundry, you need permission to create resources, because the setup begins with creating a Microsoft Foundry resource in the subscription.

A second permission is needed only if you choose in-app sign-in, where users sign in with their Entra ID account inside the app: permission to register an application in Microsoft Entra ID. The API-key approach skips that app registration step.